After a company reports results, an equity research workflow has to absorb the call and the filings, carry the new information into the financial model, and write up a draft note. Anthropic's `anthropics/financial-services` repository on GitHub includes a managed-agent template that performs those three steps in that order, with the model update coming before the note. It is called Earnings Reviewer, and its slug is `earnings-reviewer`.